Priya built a ticket-lookup tool for her logistics company and exposed it as an MCP server, which staff add to Claude as a connector on claude.ai. Sign-in goes through Microsoft Entra ID. The sign-in begins, then Claude shows "Authorization with the MCP server failed", and the token request comes back with `AADSTS9010010`.

That code, sometimes surfaced as `invalid_target`, means Entra is rejecting the `resource` value that Claude sends. Claude sets this OAuth parameter to the MCP server URL, including the path, and Entra found no Application ID URI registered on her app that matches it. This is one of several causes of that Claude error. Priya's fix is to register the MCP server URL as an Application ID URI, under **Expose an API**, on the app registration that represents her protected API.